Python and Go have mature SPIFFE Workload API clients, and a SPIFFE workload using another Anthropic SDK language can still reach the Claude API through Workload Identity Federation by way of a file. The workload obtains its JWT-SVID, the signed token carrying its SPIFFE ID, either from its runtime's Workload API client or from the command `spire-agent api fetch jwt`. After saving the token to disk, it tells the SDK where to look by putting the path in `ANTHROPIC_IDENTITY_TOKEN_FILE`.